**Migration guide: from pasted passages to citable search results (Python)**

An application that already fetches passages and pastes them into a prompt string can move them into `search_result` blocks, the Claude Messages API content type that lets Claude cite developer-supplied content.

*Pick the delivery method.* Content that is in hand before the request belongs at the top level of the user message (Method 2). Returning blocks from a custom tool (Method 1) is meant for real-time searches and dynamic RAG (retrieval-augmented generation).

*Give each passage an identity.* Use a clear, permanent URL as `source` and a descriptive `title`. Divide long passages into logical text blocks, which gives Claude finer citation boundaries.

*Add the two settings.* `citations` and `cache_control` both go on the search result block, side by side. Caching remains subject to prompt caching's minimum cacheable lengths and other requirements, and the short texts below are placeholders.

```python
from anthropic import Anthropic

client = Anthropic()

guide = {
    "type": "search_result",
    "source": "https://docs.company.com/guide",
    "title": "User Guide",
    "content": [
        {"type": "text", "text": "Installation: ..."},
        {"type": "text", "text": "Configuration: ..."},
    ],
    "citations": {"enabled": True},
    "cache_control": {"type": "ephemeral"},
}

response = client.messages.create(
    model="claude-opus-5-6",
    max_tokens=1024,
    messages=[
        {
            "role": "user",
            "content": [guide, {"type": "text", "text": "How do I configure it?"}],
        }
    ],
)
print(response)
```

*Read the output differently.* With citations enabled, `claude-opus-5-6` attaches citation references to whichever text blocks in its reply draw on the guide, so the application can take attribution from those references. A prompt demanding only JSON might yield few or none. Top-level delivery applies to the Messages API; Managed Agents accepts search results only in tool results.